**Who controls publishing to the org library in Claude, and what are the options?**

Organization owners control it. In admin settings on claude.ai, owners choose how members can publish the skills and plugins they built to the organization's library, where everyone in the organization can find and use them. There are three settings to pick from: Open, Requires review, or Off. With Requires review selected, publishing requests go to one queue. The chosen setting also applies to new versions of a skill or plugin that has already been published.